**Briefing: how Warp says teams measure and improve their agents**

*Subject.* Warp, a platform for cloud software factories listed on the Claude Marketplace. A software factory here means specialized agents orchestrated to carry out engineering work. The claims below are Warp's, as stated in its listing.

*The headline claim.* Evals (evaluations), benchmarks and self-improvement come built in. The listing says they "help teams automate development, measure performance, and continuously improve."

*Measuring.* Under the heading "Benchmark and evaluate agents," Warp describes three activities:

- Agents are tested on the team's own tasks.
- Models can be compared with each other, and so can harnesses, the software that runs a model as an agent.
- Results are measured along three dimensions: cost, quality and performance.

*Improving.* A separate capability, headed "Continuously improve," names three built-in components: scorers, observability and self-improvement agents. Teams use them, in the listing's words, "to improve your factory with every run."

*How the two differ.* The benchmarking capability is described in terms of comparison, setting one model or harness against another on tasks the team supplies. The improvement capability is described in terms of repetition, with the factory itself as the thing being improved and each run as the occasion for improving it. Both are parts of the platform's built-in tooling.